Nothing in the code of a board-game rules assistant changed, but overnight it stopped opening a publisher's rulebook page that its own site list permits. A colleague mentions that an administrator adjusted some organization settings.

Those settings reach Claude Managed Agents (beta) sessions. On the Capabilities page of the Claude Console, at platform.claude.com/settings/capabilities, an administrator can switch off web search or web fetch, or restrict their domains. If a tool is off, each call gives the agent an error result, and the session carries on. If domains are restricted, a fetched URL or search result has to clear two sets of rules: the organization's restrictions and the tool's own domain lists, such as `allowed_domains`. The developer should check that page, and ask the administrator whether `web_fetch` is on and whether the publisher's domain passes.